Once a significant group of TRES Finance sub-transactions has been found, the next question is how it splits by method. The answer comes from filtering on `belongsTo_In` (wallet), `asset_In` (asset key), `balanceFactor` (direction) and `excludeRollups: true`, grouping with `groupBy: ["tx__method_id"]`, and aggregating COUNT of `id` along with AVG and MAX of `amount`. Checking for a dominant sub-transaction type is optional: swap in `groupBy: ["type"]`, which helps only if a `subtxType` rule is planned. In the tres-rollup-rules skill of the TRES Finance plugin for Claude Code, the method query is named `DrillMethod`.